Consider two conversations on the Claude API that both continue on Claude Haiku 5.5. One began on Claude Opus 4.8 and its reasoning remains usable; the other began on Claude Opus 5 and its reasoning does not. The difference comes from the set of models whose thinking blocks Claude Haiku 5.5 can read. Inside that set are Claude Haiku 4.5, Claude Sonnet 5, Claude Opus 4.8 and earlier models. Outside it are Claude Sonnet 5.5, Claude Opus 5, Claude Opus 5.5 and the whole Claude Fable and Claude Mythos lines. Preserved thinking calls this test the model check.